**Names of people who never used the add-in**

While debugging a slow scheduling request, an observability engineer spots a supplier's email address and a colleague's meeting title in the telemetry. Neither person had touched Claude.

Both came through tool outputs from Claude for Outlook. At a custom OpenTelemetry collector (Claude Enterprise or direct-provider deployments), those outputs can include emails, attachments, and calendar entries that Claude reads with a tool, along with the names and email addresses of senders, recipients, and attendees. When Claude looks for a meeting time, they can include other people's free and busy times. If a person's calendar sharing lets the user see that person's meeting titles, the collector can receive the titles as well.

A collector delivered by an administrator-managed settings document gets tool outputs only if the administrator selected the tool outputs category and turned traces on.